**Why some Agent SDK spans have no token numbers**

A failed or aborted model request in a Claude Agent SDK trace can show up with a duration and a model name but nothing about tokens. The Claude Code CLI, which produces the SDK's OpenTelemetry data, depends on the API request handing back usage data before it can record how many tokens were spent. Without that usage data there is nothing to write, so the span may omit its token counts. These spans come from the tracing feature, currently in beta.